Suppose on-call engineers should land in their own clone of `acme/payments` with this two-line diagnostic prompt waiting in Claude Code:

```text
Investigate the failed deploy of payments-api.
Check recent commits to main and the last successful build.
```

Putting the GitHub slug in `repo` and the URL-encoded text in `q`, with `%0A` for the line break, yields the deep link below. Substitute your own `owner/name` slug for a different repository.

```text
claude-cli://open?repo=acme/payments&q=Investigate%20the%20failed%20deploy%20of%20payments-api.%0ACheck%20recent%20commits%20to%20main%20and%20the%20last%20successful%20build.
```